**Our firm already pays for CoCounsel Legal, so I assume the license is all I need to use its connector in Claude. Is that right?**

No, the license is one of three prerequisites. To use the Thomson Reuters CoCounsel Legal connector in Claude, you need a CoCounsel Legal license, you must have switched to the next generation of CoCounsel, and you need a Thomson Reuters Account. All three apply together. A licensed user who has not yet moved to the next generation of CoCounsel does not meet the requirements, and neither does a licensed user without a Thomson Reuters Account. Before adding the connector from the Claude marketplace, check the version of CoCounsel you are on and confirm that you have the account.